**Q: Our site, our funder and our regulator all give different retention periods for trial records. Which one does the protocol template in Anthropic's clinical-trial-protocol skill want us to use?**

Use the longest one. The clinical-trial-protocol skill in Anthropic's anthropics/healthcare GitHub repository includes `FDA-Clinical-Protocol-Template.md`, a suggested format for NIH-funded Phase 2 and 3 trials run under an FDA Investigational New Drug (IND) or Investigational Device Exemption (IDE) application. Its section 10.1.9.2, "Study Records Retention," asks the protocol to state how long the investigator maintains all records pertaining to the study. It instructs the investigator to apply the most conservative retention rule, which it defines as the rule with the longest period.